**Q: Does an MCP Maintainer get commit access across the whole project? What else comes with the title?**

The merge rights are scoped. A Model Context Protocol Maintainer can merge in the areas they own, for example a particular SDK, tool or docs area, while administrative rights on all repositories belong to Core Maintainers and Lead Maintainers. Beyond merging, a Maintainer may sponsor new Members, new Maintainers and SEPs (Specification Enhancement Proposals). Maintainers are also brought into roadmap and prioritization discussions, and their names appear in `MAINTAINERS.md` in the `modelcontextprotocol/modelcontextprotocol` repository on GitHub.